**Q: So I've got a photo of a receipt that goes on forever, very tall and skinny. What's a sensible way to hand something that big to Claude?**

Cut the picture into chunks and send each chunk as its own image. The Claude Cookbook's vision notebook (published May 8, 2024, model set to `claude-opus-5-5`) suggests this for a really large image, and a long receipt is the case it uses. In the Claude Messages API, each piece becomes a separate `image` content block, and all of them go in the same `user` message with your question in a `text` block at the end. The approach relies on Claude's ability to reason over multiple images in one prompt. The notebook's own demonstration split a receipt in two and asked once for the restaurant name and total.